A verifier checking that the Access Transparency log (beta) has only grown needs proof hashes and the signed checkpoint that they lead to. The Compliance API's consistency proof response supplies both. Base64-encoded proof hashes arrive in RFC 9162 order in the string array `hashes`. The newest signed checkpoint, tree size included, arrives in the string `checkpoint`. The third and last field, `type`, labels the object and always reads `transparency_log_consistency_proof`.